An operations lead at a logistics firm remembers that a colleague built an analysis of late deliveries some months ago, but he cannot recall where it is. He also has a fresh question about the same data that the old analysis may not cover. His team keeps its work in Hex, and he uses Claude daily.

The Hex plugin for Claude covers both tasks. Its marketplace listing says that users can find Hex projects and answer questions with the Hex agent, Hex's own agent. The listing's headline puts the second use first: "Answer questions with the Hex agent".

Both uses rest on the plugin's connection to his Hex workspace. He adds the plugin from its Claude marketplace page with "Add to Claude". From Claude, he can then look for the delivery project and put his new question to the Hex agent.